A product manager for a financial dashboard asks whether letting Claude request enlarged views of charts is worth a sprint. He wants measured numbers before approving it.

The Claude Cookbook zoom tool, which crops a region Claude asks for and returns it magnified, was tested on Chartography. That is a public Surge AI benchmark of 100 chart-reading questions over dense, real-world charts. Each question was asked twice per model, once with the tool and once without.

Accuracy for claude-fable-5 rose from 29% to 73%, a gain of 44 points. For claude-sonnet-5 it rose from 13% to 44%, a gain of 31 points. These were single-pass measurements against the public Claude API on 2026-07-18, and a model judge graded the free-form answers.

He should plan for higher token use too, since each zoom call re-sends the conversation plus a magnified crop.